**Four budget questions and the events that answer them**

How much has a Claude Managed Agents session used so far? Its cumulative usage and tracked list cost are in `session.usage`. Has the cap paused the session? That appears as `session.status_idle`, whose `stop_reason` explains the stop. Does a thread-level event fire too? Yes: the primary thread sends `session.thread_status_idle` when pausing at the budget, even with only one agent in the session. Was the budget taken off? The confirmation is a `session.updated` event containing `budget: null`.